**Where an MCP client gets its access token**

An access token for an MCP server is not requested from that MCP server. In the example shown by the Model Context Protocol (MCP) specification 2026-07-28, the client asks the authorization server, a separate party, and receives the token from it. The timing is fixed by what the client already holds: authorization server metadata is fetched first, and only afterward do the two parties carry out the exchange that leads to the token request. That exchange is the OAuth 2.1 authorization flow.